What gets held against the spending ceiling when a Claude API workload is tuned for speed on an eval? The answer is the entire configuration (model, effort and thinking together), by what it costs per task. A figure above the ceiling by an amount inside the noise is still treated as compliant, and the comparison with today's cost works likewise. A measured latency search writes this down before comparing anything, as its cost limit per task.